You do not have to wait until every user profile exists and every end customer request has been checked for an ID before beginning the last part of Claude API user profile setup. That part, accepting terms and then checking eligibility and splitting traffic into workspaces, can get under way while the earlier work is unfinished. It is the zero data retention (ZDR) step, which concerns organizations offering ZDR to end customers (customers using Claude through their product) in promptable offerings on certain models.